`group_by[]=rbac_group_id` on the Claude API's `GET /v1/organizations/analytics/connectors` (Claude Enterprise plan, `read:analytics` scope) splits connector usage by RBAC (role-based access control) group. It attributes a user to every group they held at any point during each covered UTC day. The resulting rows are not an exclusive partition, and their sum can exceed the org-level totals.

```
GET /v1/organizations/analytics/connectors?date=2026-06-10&group_by[]=rbac_group_id
```